An on-call site reliability engineer suspects that a few notifications from Anthropic never reached her team's endpoint overnight. She asks whether the agent sessions they announced are now stranded and need to be replayed one by one.

In the Cloudflare Containers demo from anthropics/claude-quickstarts, no replay is needed. The demo's Cloudflare Worker listens for the `session.status_run_started` webhook, but it treats that webhook only as a wake-up signal. The pending work sits in the queue of the self-hosted environment, and each delivery makes the Worker drain everything that is queued, not just the session the delivery mentions.

As a result, one delivery recovers any that were missed. When the next `session.status_run_started` event arrives, the Worker claims the waiting sessions and starts a container for each.